Restock notes for a vending-machine operator are written by one Okta-registered program that calls Claude. Its developer wants Anthropic to accept that program only, and only tokens meant for Anthropic.

Both conditions belong in the `match` block of the federation rule, the Workload Identity Federation (WIF) resource that decides which Okta tokens can be exchanged for Claude API access:

```json
{
  "match": {
    "subject_prefix": "0oa1b2c3d4e5f6g7h8i9",
    "audience": "https://api.anthropic.com"
  }
}
```

The first pin is `subject_prefix`, set to the Okta service app's full Client ID with no trailing `*`. The second is `audience`, set to the value configured on the Okta authorization server, which for the Claude API is `https://api.anthropic.com`. With that pin in place, Anthropic rejects tokens issued for a different audience. The excerpt shows only `match`; a complete rule also has fields such as `issuer_id` and `target`.